`cloudflare/cloudflared` is the image, pinned by digest, that the `cloudflared` service runs in the Claude Platform MCP tunnels quickstart (research preview). In the Docker Compose file the service's command targets `http://localhost:8080`, its `TUNNEL_TOKEN` is passed in from the environment, and its network mode refers to the proxy service, `mcp-proxy`.

```yaml
services:
  cloudflared:
    image: cloudflare/cloudflared@sha256:0e56c13c7058fcef9c4f0e7d83372f82330548dbf8f8b366f3d8b506526d93b2
    command: tunnel --no-autoupdate run --url http://localhost:8080
    environment:
      - TUNNEL_TOKEN
    network_mode: "service:mcp-proxy"
    restart: unless-stopped
```